**Q: We're planning to spend a sprint rewording our agent's prompt to cut the bill. Is that where the savings usually are?**

It wasn't in Anthropic's first `hillclimb` search, the Claude API skill's automated configuration search, on tau2-bench retail. The savings came from two other levers: lowering effort on Claude Opus 5 to `low`, then switching to Claude Sonnet 5 at `low`. Prompt edits did change the agent's behavior, but produced no durable gain. One edit had the agent look up orders after login instead of asking for an order ID, and the turn it freed simply became another lookup turn. On that workload, cost per task was set by the number of turns and the cached prefix each turn re-reads, not by the wording.